**Q: I changed only `output_config.effort` between two Claude API calls and my prompt cache stopped hitting. I thought that setting had nothing to do with the prompt?**

It does affect the prompt. In the Claude Messages API, the top-level `output_config.effort` covers the entire request and shapes the rendered prompt. A different value on a later request can therefore invalidate prefixes that were cached during earlier turns, even when your messages are unchanged. The loss can be partial or total.

To avoid it, hold the top-level value steady for the life of a cached conversation. If you need different levels along the way, use per-message effort, which sets the level with a `system` message in `messages` and keeps the cache on models that support it.